**Setting medium effort for Claude Sonnet 4.6 computer use**

Anthropic's article "Best practices for computer and browser use with Claude" (May 13, 2026) includes an example request that runs `claude-sonnet-4-6` at medium effort. It turns on adaptive thinking, which lets the model decide when and how much to reason, and sets the effort level in `output_config`. The request also passes the `computer-use-2025-11-24` beta, allows 16000 max tokens, and declares a 1280 by 720 display.

```python
import anthropic

client = anthropic.Anthropic()

response = client.beta.messages.create(
    model="claude-sonnet-4-6",
    max_tokens=16000,
    betas=["computer-use-2025-11-24"],
    thinking={"type": "adaptive"},
    output_config={"effort": "medium"},
    messages=[...],
    tools=[
        {
            "type": "computer_20251124",
            "name": "computer",
            "display_width_px": 1280,
            "display_height_px": 720,
        }
    ],
)
```